**IT handed me a PEM file for our internal CA. How do I get Claude Code to accept it?**

Point the `NODE_EXTRA_CA_CERTS` environment variable at the file, and Claude Code will trust that custom Certificate Authority directly:

```bash
export NODE_EXTRA_CA_CERTS=/path/to/ca-cert.pem
```

Replace the path with the real location of the PEM file. Run the export before you start Claude Code, since variables from your shell are read once at startup and a session that is already running won't see the change. The variable can also go in `settings.json`, but Anthropic-hosted cloud sessions ignore `NODE_EXTRA_CA_CERTS` when it comes from a settings file `env` block, and in Claude Desktop the right settings file depends on the session type.